**Writing a plugin's installation setting: `set` became `update`**

Beta code or CLI scripts that write a plugin's installation setting with `set` need a new name as of Anthropic Python SDK version 2.21.0, dated 2026-12-14. The operation was renamed `update` to match the non-beta name. The rename came as plugins and plugin marketplaces became available outside beta. Since the API had stopped requiring a plugins beta header, the beta plugins methods and commands also dropped it; the header in question was `ce-plugins-2026-09-01`.